**I've published several versions of a skill. Destroying it in Terraform just drops the latest, right?**

No, all of them go. In the Anthropic Terraform provider, `terraform destroy` on an `anthropic_skill` resource deletes the skill itself together with every version it has. A skill with five versions loses all five, not only the most recent one.

This is a deletion, which differs from how the provider treats two other Claude Managed Agents resources: `anthropic_beta_agent` and `anthropic_beta_deployment` are archived permanently on destroy. Also note that some of the provider's resources have deletion protection, on by default, and while it's on, destroy ends in an error rather than removing anything it protects.